**`~/.srt-settings.json` is optional**

`~/.srt-settings.json` is the settings file in which the Anthropic Sandbox Runtime's `srt` command is given its filesystem and network restrictions. The file does not have to exist. When nothing is at that path, `srt` runs with built-in defaults, which have three parts: no network access, no writes outside the default write paths, and unrestricted reads.